**I freelance and bill my clients through PayPal, and chasing late payers eats my Fridays. Which invoicing tools does the PayPal connector for Claude have?**

Seven invoice tools appear for the PayPal MCP server in the Claude marketplace:

- `create_invoice`
- `list_invoices`
- `get_invoice`
- `send_invoice`
- `send_invoice_reminder`
- `cancel_sent_invoice`
- `generate_invoice_qr_code`

Going by their names, they cover creating an invoice, listing invoices or retrieving one, sending it, sending a reminder, cancelling one that has already been sent, and generating a QR code for it. For following up with late payers, `send_invoice_reminder` is the tool whose name matches the job. Creating and sending are listed separately, as `create_invoice` and `send_invoice`.